The maintainer of a pull-request review bot used to catch refusals and resend them to another model by hand. She is switching to letting the API change models itself and wonders whether her cleanup code can go.

It stays. With Resumable Messages (beta, `resumption-2026-10-08`), the rules for `fallback` blocks, which mark where another model took over, cover two routes. One is a retry: the refusal's `stop_details.resumption` has type `available_on_other_model`, the bot resends within 5 minutes with `resumption.token` set, and `messages` ends in the turn's complete blocks. The other is server-side fallback on a request that enables Resumable Messages.

On either route, the bot hides restarted text but keeps it in `messages`, returns complete blocks unchanged, keeps the beta header, and never runs a result-less tool call that precedes the `fallback` block. A retry sent without those blocks differs: the other model starts the turn again, and the blocks are discarded.